**I assumed that supply-chain integrity for MCP servers was decided to be the registry's job. Is that right?**

That decision has not been made. Supply-chain integrity is an open discussion topic of the Model Context Protocol (MCP) Security Interest Group, and the open question is where it belongs: in the protocol, in the registry, or in a companion standard. No champion is assigned to the item. The subject covers the integrity of locally executed server binaries and packages, with risks such as typosquatting, unpinned dependencies, and unsigned artifacts, along with how clients can verify what they spawn. What the Registry Working Group does own is running and securing the hosted Registry service, for which the Security Interest Group supplies threat input on provenance and publishing.